**Two reasons there is no write-back step**

A write into Office's storage could break a Claude Office add-in setup that currently works. The correct fix for missing chat history also varies with the cause of the loss. For those two reasons, the export tooling in the claude-for-msft-365-install plugin stops at making a copy and leaves restoration out on purpose. That applies on both platforms: neither the macOS script, `export-addin-data.sh`, nor the Windows script, `export-addin-data.ps1`, loads anything back into the add-in.